**Q: 480 skills on one Claude Managed Agents agent today, 40 more coming next sprint. Problem?**

Yes, because 520 is over the limit. An agent, the persisted configuration that Managed Agents sessions run from, lists its skill references in the `skills` array, and that array holds a maximum of 500. At 480 you have room for 20 more. To add all 40, drop at least 20 references that the agent no longer needs, or divide the skills between two agents so that each list stays within 500.

The field itself is optional. An agent that uses no skills can omit `skills` entirely, since only `name` and `model` are required.